To see which organization setting changed and what it held before and after, call the Claude Compliance API endpoint `GET /v1/compliance/activities`, which lists compliance activities for the authenticated tenant. The before and after values sit in `previous_value` and `current_value`, and code that reads them has to allow for either one being absent or null. A `type` field beside them identifies the setting, with the setting's own identifier as its default. These objects, one for each setting that changed, make up the `updates` array of a `ClaudeOrganizationSettingsUpdated` activity.